**Our proxy adds the bearer token. How do I stop the SDK from sending one?**

*Traffic to Claude Models on Google Cloud (Anthropic managed) goes through a proxy that attaches the Google token. The app itself shouldn't send auth.*

Set the skip-authentication option, and the SDK client sends no `Authorization` header. In Python:

```python
from anthropic import AnthropicGoogleCloud

client = AnthropicGoogleCloud(skip_auth=True)
```

The name varies by SDK:

* **TypeScript and PHP:** `skipAuth`
* **Go:** `SkipAuth`
* **Java:** `.skipAuth()`
* **C#:** `GoogleCloudClientOptions.SkipAuth`
* **Rust:** `.auth(Auth::None)`

You can't combine this setting with the other credential options, so drop any token provider or Google credentials object from the client. The `ant` CLI has no equivalent setting.